**After the bids are read in, will I see them in the chat, or do I have to go digging through saved files?**

With the `supplier-quote-request` skill in Claude for Manufacturing, you get both a visible summary and a saved record. Claude is told to show every ingested bid record in its reply as a summary table covering the supplier, the source file, the prices at each quantity break as quoted, and `fields_missing` under that exact name. The full record is saved as well. The skill's reasoning is that the buyer reads the reply: a record that exists only in a file nobody opened has not been shown, and a raw YAML block "is shown but not read". The table format is defined in `shared/replies.md`.